Claude Code has one tool for locating files that match a pattern and another for finding a pattern within the text of files. The first is called `Glob` and the second is called `Grep`. A person running Claude Code on macOS, Linux, or WSL won't have either one by default, since both are left out of the default tool set on those three platforms.